YUV420, also called I420, is the planar format that the Zoom plugin's Windows Send Raw Video example (anthropics/knowledge-work-plugins) uses for custom frames. A frame has three planes. The Y plane carries brightness and holds width × height bytes, while the U and V planes carry color and each hold one quarter of the Y plane's size. From those sizes the example derives the total as `ySize + uvSize * 2`.

```cpp
size_t ySize = width * height;
size_t uvSize = ySize / 4;
size_t frameSize = ySize + uvSize * 2;
```